A concert-lighting rental shop made its own signing files for the link between Claude Enterprise and its gear-booking MCP server, but the Compose file still tells setup to register an authority of its own. With the MCP tunnel option "Your own CA", you redirect the setup component to your certificate authority (CA) after an Owner has helped add that CA to the tunnel.

In `docker-compose.yaml`, replace the `--register-ca` line in the `setup` service with:

```yaml
      - --ca-dir=/data/own-ca
```

From the deployment directory, create the folder, copy the CA files with mode 0400, and run setup:

```bash
sudo install -d -m 0700 -o 65532 -g 65532 data/own-ca &&
  sudo install -m 0400 -o 65532 -g 65532 /path/to/ca.crt /path/to/ca.key data/own-ca/ &&
  docker compose run --rm -T setup
```

Look for `init completed successfully` at the end of the log. If it is missing, correct the setup error.